**Reading every page of External Storage results**

To collect all of an organization's External Storage when it spans several pages, a client of the Claude API's beta endpoint `GET /v1/organizations/external_storage` repeats the request with a cursor taken from the previous response, and stops once that cursor comes back null. The cursor is opaque, so it is passed along as received rather than written as a page number. In List External Storage, the cursor arrives in the `next_page` field and is returned to the server in the `page` query parameter (`?page=`).